A shell loop at a vineyard-management startup slices the repository into pieces and mails partial bug reports to a developer, who merges them by hand. Claude Managed Agents can run the whole job, and Anthropic's defect-search benchmark used two layouts for a corpus larger than one context window.

In the solo layout, one model runs one session per part, and each session receives the findings so far.

In the team layout, an orchestrator (Claude Fable 5.2, Claude Fable 5.1, or Claude Opus 5.5 at `high` effort) delegates through multiagent orchestration, the `multiagent_20261001` type. One predefined agent serves as the subagent at its model's default effort. It is called once per part, up to 25 at a time, with inline agents and dynamic workflows turned off.

Both layouts finish with one more session, without subagents, that assembles the findings. That session replaces the manual merge.